**Timeline study: the life of one prompt cache entry on Claude Opus 5.6**

A report generator calls the Claude Messages API with prompt caching enabled and the default 5-minute lifetime. Each request opens with the same long prefix, the part of the prompt up to the cache breakpoint.

- **10:00:00.** Request A starts. No recent query has cached this prefix, so the full prompt is processed and the prefix is cached once the response begins. The lifetime counts from this request's start.
- **10:04:00.** A's long response finishes streaming. Four of the five minutes have gone, because generation time is part of the lifetime.
- **10:04:30.** Request B starts inside the window of about one minute that remained. The system finds the prefix and uses the cached version. This use refreshes the entry at no additional cost, and the lifetime now runs from B's start, to about 10:09:30.
- **10:12:00.** Request C starts after the entry has expired. It is handled as A was: full processing, then a new write.

On Claude Opus 5.6, base input is $4 per million tokens. A and C pay the 5-minute write rate of $5 (1.25x base) for the prefix, while B pays the hit rate of $0.20. Output costs $20 per million tokens.

Two remedies would have turned C into a hit. One is scheduling it to start within five minutes of B's *start*. The other is the 1-hour cache duration, meant for cases where 5 minutes is too short; its writes cost 2x base input, or $8 per million tokens on this model. With expensive misses and irregular gaps, compare that higher write price against the repeated $5 writes it would avoid.